**Q: How is the policy-monitor sweep supposed to know that our App Store label or cookie setup has gone stale?**

Through fields in the practice profile, the team configuration used by the privacy-legal plugin in anthropics/claude-for-legal. The policy-monitor skill calls for adding each commitment surface's location and last-updated date there, so the sweep can check every surface against the current privacy policy and flag divergence.

Typical flags concern an App Store label or a consent management platform (CMP) configuration older than the latest policy update. The skill's sample wording is: "Privacy policy updated [date]. App Store label last updated [earlier date] — may not reflect the new data category. CMP last configured [date] — verify cookie purposes match the policy."